**I assumed branding in the Zebra BI plugin was purely visual and couldn't touch how the text reads. True?**

That assumption is mistaken. The `story-brand` skill in the Zebra BI plugin for Claude covers the wording as well as the look. It sets the brand that data stories are dressed in, meaning the PDF, the PowerPoint deck and the Excel workbook that surround the Zebra BI charts. It also sets the voice in which the narrative is written, so the brand you define shapes how a story reads and not only how it appears.